To print a risk grade, the violated categories and a reason for every comment in a list, a Python application needs a function that returns those three things per message. Anthropic's content moderation guide supplies one that has Claude perform the evaluation. The loop below passes each comment together with the application's unsafe categories to that function, `assess_risk_level`:

```python
for comment in user_comments:
    risk_level, violated_categories, explanation = assess_risk_level(
        comment, unsafe_categories
    )

    print(f"Risk Level: {risk_level}")
    if violated_categories:
        print(f"Violated Categories: {', '.join(violated_categories)}")
    if explanation:
        print(f"Explanation: {explanation}")
```